The byte caps `tool_use_input_max_bytes` and `tool_result_max_bytes` bound each tool block returned by the Compliance API's remote session messages endpoint (Claude Enterprise only). Each defaults to 10,000 bytes, and a block shortened by either one carries `"truncated": true`. A value of `-1` selects the server maximum, about 1 MiB for each string, while `0` returns 400 Bad Request.

```bash
curl --fail-with-body -sS -G \
  "https://api.anthropic.com/v1/compliance/apps/sessions/remote/cse_01WpQrStUvXyZaBcDeFgHjK6/messages" \
  -H "x-api-key: $ANTHROPIC_COMPLIANCE_ACCESS_KEY" \
  -H "anthropic-version: 2026-10-21" \
  --data-urlencode "tool_use_input_max_bytes=-1" \
  --data-urlencode "tool_result_max_bytes=-1"
```